Invoice reconciliation is the task behind a pair of sample prompts for one Claude plugin. A user begins with "Reconcile this month's invoice export against payments in Snowflake and flag mismatches." A tolerance is then set with "Count anything within $1 as a match, rerun, and share the unmatched list with my AP manager." Both are offered as things to try asking in the marketplace listing for Prophecy DataGPT.